**Troubleshooting: empty or missing fields on Claude Security knowledge-document activities**

*Symptom.* An integration that reads `GET /v1/compliance/activities` in the Claude Compliance API fails on certain events about knowledge documents in Claude Security scan projects, because a value it expected is blank or not there.

*A deletion has a blank `memory_id`.* The activity `claude_security_knowledge_document_deleted` reports that a document was deleted from a scan project. When the deletion did not return the document's ID, `memory_id` is empty. The record still has `actor`, `scan_project_id` and `workspace_id`, so file it under the project.

*A deletion has no `previous_memory_version_id`.* That optional field normally holds the "memver_..." version that was current when the document was deleted. It is left out when the deleted version could not be confirmed.

*A deletion has no `access_via`.* This field explains how the actor was authorized: as the project's "owner", as an individually added "member", through an "organization_share" with the actor's organization, as an "organization_admin" of the organization's security scanning, or through an "organization_capability", an all-projects capability such as "Manage all projects". Its absence means that no project relationship was involved.

*A creation has no `memory_version_id`.* On `claude_security_knowledge_document_created`, this field names the version that the change produced. In rare cases no version identifier is available and the field is absent.

*An update has no `updated_fields`, or an empty array.* On `claude_security_knowledge_document_updated`, the array lists "content" when the text changed and "name" when the name changed. Events that did not record which parts changed omit it or leave it empty, so an empty list is not evidence that nothing changed.

*Fix.* Read each optional field with a fallback and accept an empty `memory_id` on deletions.